**Claude Code's EBADF transcript error on Windows**

`Windows reported an error (EBADF) when Claude Code read this session's transcript file` appears when you resume a session on Windows, its saved transcript opens normally, and the read then fails with the system error EBADF. The system error gives no reason, so the message suggests a likely one: other software intercepting file reads, such as security, encryption or endpoint-management tools. A `claude --resume` or `claude -p` command exits with code 1 afterward. After `/resume` inside a session, the current session keeps running. This explanation is shown from v2.1.282.